**Questions and answers: adding, assigning, and removing Claude Enterprise custom roles**

Custom roles are permission sets available on Claude Enterprise plans. They affect only members whose role is set to "Custom."

**Where does a new role start?**
It starts in Organization settings > Roles, with the "Add role" button. You enter a name, select the groups that get the role, and then configure capabilities, admin permissions, connectors, and models. Clicking "Save role" finishes the job.

**Can I give a role to just one person?**
Not directly. Groups receive custom roles, and members get them by belonging to those groups.

**How do I attach an existing role to a group?**
There are two routes. From the role's side, open Organization settings > Roles, click the role, choose one or more groups in the groups selector, and click "Save role." From the group's side, assign the role while creating or editing the group in Organization settings > Groups.

**How do I remove a role entirely?**
Click the menu button on the custom role and select "Delete role." Its permissions are then withdrawn from all the groups it was assigned to.

**What do members lose after a deletion?**
They lose whatever that role granted, unless another role in their chain grants the same thing. Suppose a deleted role provided web search and Claude Code, and a member's second group has a role that provides web search. That member keeps web search and loses Claude Code.